Informed consent is a step Anthropic asks developers to take before enabling the computer use tool in their own products. That tool gives Claude screenshots plus mouse and keyboard control of a desktop environment. The step has two parts: explain the relevant risks to the end users, then obtain their agreement. It exists because computer use carries risks distinct from those of standard Claude API features, and the risks are heightened whenever Claude interacts with the internet.